**Question:** I expected a "Want more Claude?" card with an Upgrade button in Claude for Android's Settings. Mine shows a "Claude Pro" card instead. Is something broken, and how do I subscribe from here?

**Answer:** Nothing is broken; that card is simply the other route to Claude Pro. On the "Claude Pro" card, tap the button whose label begins with "Get Pro plan." From there you go straight to the payment instructions and complete the in-app purchase. This path skips the step of choosing between monthly and annual billing, which belongs to the "Want more Claude?" route.